For looking at Celigo flows and how they have run, Claude can be given `list_flows` and `list_flow_runs`; for errors there are `list_flow_errors` and `get_flow_error_retry_data`; and for stopping a run there is `cancel_flow_run`. Current jobs and execution logs are covered by `list_current_jobs` and `list_execution_logs`. All seven tools belong to the Celigo connector in the Claude marketplace.